Move-by-move commentary in a chess-coaching app comes from the Claude API, and the developer has crossed a higher effort level and a larger Claude model off the test list, assuming both must break the per-game cost cap.

A measured latency search does class both as paid levers, meaning changes that cost more. They differ from other paid levers in one respect: their cost per task is known only once they have run. The search therefore keeps them in the sweep of model x effort x thinking, gives them the quick first pass (which uses a subset of the eval's tasks), and judges them on the cost measured there.

The developer restores both entries. The cost limit applies to each whole configuration of model, effort and thinking, and a cost per task within the measurement noise of the limit counts as within it.